During a test of his online guitar-lesson site, a teacher watches a pupil switch on her camera, and nothing appears on his screen. His code never reacts when someone else's camera changes.

The Session Join Pattern example in the Zoom plugin, a partner-built Claude plugin in Anthropic's knowledge-work-plugins repository, marks the web Zoom Video SDK event `peer-video-state-change` as "CRITICAL for rendering". Its payload carries an `action` and a `userId`. When `action` is `'Start'`, the example awaits `stream.attachVideo()`, which returns an element, and appends that element to the user's container in the DOM. For any other action it detaches the video.

```javascript
client.on('peer-video-state-change', async (payload) => {
  const { action, userId } = payload;
  if (action === 'Start') {
    const element = await stream.attachVideo(userId, VideoQuality.Video_360P);
    document.getElementById(`video-${userId}`)?.appendChild(element);
  } else {
    await stream.detachVideo(userId);
  }
});
```

The `stream` object comes from `client.getMediaStream()` after joining, and the page needs a container with the matching ID.